**Design note: two telemetry destinations in Claude Desktop on 3P**

A third-party (3P) deployment of Claude Desktop can report to Anthropic and to an OpenTelemetry collector, and different managed-configuration keys control each. The four main keys below date from version 1.2581.0.

**Reports to Anthropic.** Essential telemetry consists of crash, error and performance reports. Their content covers stack traces and error messages, which process crashed, why a startup failed, performance timings, and version and OS metadata. A few settings (the inference provider is one) and a one-way digest of a session ID can appear as well. Memory dumps are not sent.

Reports carry a random install ID and an organization ID. The related key is `deploymentOrganizationUuid` ("Organization UUID"), a string holding a UUID that the administrator generates, or that the Admin Console sets automatically. It tags telemetry so that Anthropic support can locate the organization's events, and users' local data is stored under it. Authentication does not use it.

Setting the boolean `disableEssentialTelemetry` ("Block essential telemetry", default `false`) blocks these reports, along with the app's product-usage analytics and Claude Code's error reports. The app then only logs crashes.

**Export to a collector.** The string `otlpEndpoint` names the destination for OpenTelemetry logs and metrics; blank means disabled. Code sessions on an SSH host or in WSL use this collector too, and their telemetry has `process.owner` (the OS login name on the computer running the app) plus `enduser.id` unless `endUserAttribution` is off.

`otlpProtocol` selects the exporters' transport: `http/protobuf` by default, `http/json` or `grpc`. Under `grpc`, some exports, including the app's own events, still use HTTP to that endpoint.